**Which builders in Anthropic's Java SDK accept `.cacheControl(...)`? Looking at tool definitions in particular.**

Tool definitions are covered: `Tool.builder()` has a `.cacheControl(CacheControlEphemeral)` method. `CacheControlEphemeral` is the object that turns on prompt caching in a Claude API request, and you can attach it in these places:

- On a text block, through `TextBlockParam.builder()`. This is how a system prompt is cached with `.systemOfTextBlockParams(...)`.
- On a tool, through `Tool.builder()`.
- At the top level of the request, through `MessageCreateParams.Builder`.

The top-level form looks like this:

```java
MessageCreateParams params = MessageCreateParams.builder()
    .model("claude-opus-5-6")
    .maxTokens(16000L)
    .cacheControl(CacheControlEphemeral.builder().build())
    .addUserMessage("Hello")
    .build();
```

Each of the three methods takes the same `CacheControlEphemeral` type, imported from `com.anthropic.models.messages`.